**The call with `bill_to: "user_profile"` succeeded against my second org. Can I call the Linked billing test passed?**

Not from the response alone. A billed Claude API request that succeeds returns a normal response, with nothing in it about who paid. Verification happens in the Claude Console, in two steps taken in order. Begin by confirming that the test customer is linked, using your User profiles page or your app's **Overview** tab. After that, confirm the bill: the test customer's Linked platforms page displays your app's spend, and on your User profiles page the request counts in **Requests** and **Tokens** but stays out of **Your spend**. Once both checks pass, publish the app so your customers can link it. Linked billing is in beta under Claude Platform OAuth.